Delegation is the first core competency of AI Fluency, as taught in Claude Academy's AI Fluency Framework Foundations course. It is the practice of making thoughtful decisions about who does which work. A person exercising Delegation sorts work into what they will do themselves, what they will do together with AI, and what they will let AI handle independently. The competency also covers how to distribute those tasks effectively once the choices are made.